**Q: We have about 400 people in Slack. If I add Claude Tag, am I buying 400 more Claude seats?**

No. Adding Claude to Slack with Claude Tag, Anthropic's Slack integration for Team and Enterprise plans, carries no per-seat charge. Work in channels, threads, and group DMs is billed by usage. That work draws on your organization's usage balance, a sum in your organization's billing currency that an Owner in your Claude organization funds. One-to-one DMs are handled differently: when a member has connected a Claude account, their DM runs on that account and doesn't touch the balance.